Thousands of alt-text captions need regenerating for a stock-photo marketplace, and the Ruby backfill task that does it runs in an application where OpenTelemetry tracing is already set up. The engineer doesn't want this one-off batch of Claude API calls crowding the traces that his team reads every day. His first idea is to comment out the tracing setup until the job finishes.

The Anthropic Ruby SDK has a switch on the client for this. Passing `false` as the `open_telemetry:` option of `Anthropic::Client.new` turns off OpenTelemetry tracing for that client:

```ruby
quiet_client = Anthropic::Client.new(open_telemetry: false)
```

He gives `quiet_client` to the backfill task and leaves the `OpenTelemetry::SDK.configure` block in place. The same option takes a hash of settings, such as `tracer_provider:` and `traces:`, on clients that should be traced.